**Slugs and UUIDs in custom tool results**

Slugs and UUIDs are examples of semantic, stable identifiers, the kind your code should put in the result of a Claude Managed Agents (beta) custom tool. A custom tool is an operation you define and your application runs. Prefer these identifiers to opaque internal references. The rest of the result should be limited to the fields Claude needs to determine its next step, since a bloated response wastes context and makes the important parts harder for Claude to extract.